**Q: Install steps for Clinical Trial Forecast? Both for me alone and for the whole org.**

Both routes use the same file, `clinical-trial-forecast-<version>.zip`, from the releases of Anthropic's life-sciences repository (anthropics/life-sciences).

To install it just for yourself, open Claude Science and go to Settings > Skills > Add skill > Upload a skill, then pick that zip.

For an organization, an admin does the upload in claude.ai instead, under Organization settings > Plugins & skills > Upload a skill. That route has one extra condition: the Skills switch on the Policy tab must be on. Either way, the skill itself runs in Claude Science.